**I've been treating every `office_agents` session in Claude's Compliance API as Microsoft 365. Then `office_agents/google_slides` showed up. What's going on?**

The prefix is shared. The Claude add-ins for Google Docs, Google Sheets, and Google Slides produce local sessions, returned by `/v1/compliance/apps/sessions/local`, and their `product_surface` values begin the same way as the Microsoft ones:

```
office_agents/google_docs
office_agents/google_sheets
office_agents/google_slides
```

Classify on the full value rather than the prefix. When `product_surface` is just `office_agents`, it doesn't say which app the session came from: the origin can be Claude for Microsoft 365 or one of the Google add-ins. Maturity differs too. Coverage of the Google add-ins is in beta, whereas Claude for Microsoft 365 coverage is stable. The session endpoints are available only to Claude Enterprise organizations.